**Letting unattended runs move files**

A headless, background or scheduled Claude Code run that moves files with `mv` may need a new permission entry after updating to 2.1.340. An allow rule like the following covers it:

```
Bash(mv *)
```

The rule became necessary because that release made Claude Code ask before each `mv`, with no exceptions, when running in accept edits mode.